**There's an `azp` claim in my AKS pod's Entra token and I can't place it. Is it the app registration I created for the Claude API?**

No, the app registration's client ID is in `aud`. In a v2.0 Microsoft Entra token, `azp` holds the Client ID of the user-assigned managed identity. You can confirm it against this output:

```bash
az identity show \
  --resource-group <RESOURCE_GROUP> \
  --name claude-inference-identity \
  --query clientId -o tsv
```

When you use Workload Identity Federation for the Claude API on Azure Kubernetes Service (AKS), that single value appears in three places: the `azure.workload.identity/client-id` annotation on the Kubernetes service account, the `AZURE_CLIENT_ID` variable that the webhook injects into the pod, and the token's `azp` claim. A v1.0 token carries the client ID in `appid` instead.